**Worked example: renaming a function in an unfamiliar repository with Claude Code**

Suppose a developer must rename a commonly named function in the billing code of a large repository whose layout is unconventional. This hypothetical walkthrough applies Anthropic's May 2026 recommendations for Claude Code.

The team keeps a codebase map, a short markdown file at the repo root with one line per top-level folder, which Claude can scan before opening anything. An illustrative version:

```markdown
- billing/ : invoice and payment services
- vendor/ : third-party code
- gen/ : generated files
```

Had there been hundreds of folders, the root file would describe only the highest-level structure and leave detail to subdirectory CLAUDE.md context files. In a simpler repository, an @-mention of the directory would do the same job.

The developer starts Claude Code inside `billing/`, because Anthropic says Claude works best when scoped to the relevant code. The root CLAUDE.md still loads, since Claude Code climbs the directory tree and reads every such file it meets.

Both `vendor/` and `gen/` stay out of view through `.ignore` files and `permissions.deny` rules committed in `.claude/settings.json`, which the whole team shares. A colleague who maintains the code generator overrides those exclusions in local settings only.

Exploration goes to a read-only subagent, an isolated Claude instance with a separate context window that returns only its final result. It maps the subsystem and writes its findings to a file, and the main agent then edits with the full picture, a practice Anthropic reports among some teams whose setup is in place.

Grep could return thousands of matches for the name and consume context on opening files. The team has installed a code intelligence plugin and the language server binary, so language server protocol (LSP) lookups filter to the same symbol before Claude reads anything.